`/plugin` is the command for installing Claude Code plugins, the bundles of slash commands, subagents, MCP (Model Context Protocol) servers, and hooks that Anthropic announced in public beta on October 9, 2025. The command is run directly within Claude Code:

```
/plugin
```

According to Anthropic, plugins installed with it work across both the terminal and VS Code.